Ingrid built her account-linking page on a laptop, where an address starting with `http://` worked fine. She is about to deploy the server for her cycling club's members and notices that the old address is still in the configuration.

Her server uses the Model Context Protocol (MCP) and sends that address through URL mode elicitation, the feature that lets a server direct a user to an external web page by way of the client. MCP version 2026-07-28 says that servers requesting elicitation SHOULD use HTTPS URLs in non-development environments. The recommendation doesn't cover her laptop setup, but it does cover the club's live deployment.

Before release, Ingrid changes the elicitation URL to an `https://` address, in the style of the specification's example, `https://mcp.example.com/connect?...`. HTTPS is one of several URL rules: the address also MUST NOT be pre-authenticated or carry sensitive user information.